**Q: My MCP host already has a skill's full file list. Must it still go to the server every time something asks what's in a folder?**

No. Under the MCP Skills extension (`io.modelcontextprotocol/skills`), when a skill has a manifest, meaning the complete list of its files with URIs, digests and sizes, a host MAY answer directory queries from that manifest.

The `resources/directory/read` method is not limited to such skills. It also supports dynamic skills, whose entry has `"resources": "dynamic"` for generated content, and other resource trees. It remains an optional method that clients MUST NOT call unless the server declares `directoryRead: true`.